**Does fast mode only work locally, or can our Claude Code cloud sessions use it? We run a self-hosted runner.**

Cloud sessions can use it, provided fast mode is available on your account. Fast mode, the higher-cost, lower-latency setting in Claude Code, works both in sessions on Anthropic-managed infrastructure and in sessions on a self-hosted runner that uses the Anthropic API, so a setup like yours qualifies.

Check the version first: the session's environment needs Claude Code v2.1.271 or later. The normal fast mode requirements carry over to the cloud as well. For example, subscription plans still need usage credits turned on, and a Team or Enterprise organization still needs an Owner to enable fast mode.